A screenwriting tool keeps its own "story so far" digest, written by code that the developer has tuned for plot and character details, and she wants to shrink long Claude Fable 5.1 sessions with it herself. Her worry is the Claude API's prefix check, which passes a thinking block only while the system prompt, the tool list, and every earlier message are unchanged. Splicing the digest in ahead of retained turns would be summarizing in place, which fails that check.

One approach to client-side compaction avoids the problem. She replaces the whole history with two items: one summary message and the new user turn, with nothing else. No recent assistant turns come along, so no thinking blocks carry over and nothing can fail the check. Claude Fable 5.1 then thinks afresh on the compacted conversation.